The field `access_type` decides which tool a platform uses to create certain user profiles during Enterprise Frontier Safeguards (EFS) onboarding. The Claude Console has no way to set it. For a customer who buys API access from the platform, the user profile is therefore created with the Claude API. SDK spellings vary: Java and PHP use `accessType`, while C# and Go use `AccessType`.